**No errors anymore since dropping is on, so my alerts are blind. What number should I watch?**

With `prefix_mismatch_behavior: "drop_block"`, the Claude API removes thinking blocks that fail the preserved-thinking prefix check (the test that earlier conversation is unchanged) and the request succeeds, so status codes tell you nothing. Read the response's `input_transformations` field. For each session, count the responses that contain a `prefix_binding_mismatch` entry.

That field requires the `thinking-binding-controls-2026-08-01` beta; without it, drops are silent. Don't confuse the entry with `model_binding_mismatch`, which comes from the separate model check after a model change. Use the per-session count to find the affected conversations, then fix the edit that causes the mismatch.